**Anthropic C# SDK 12.46.0 (2026-09-04)**

Version 12.46.0 of the Anthropic C# SDK, released on 2026-09-04, shipped three API changes. It added `workspace_id` as a request option intended for multi-workspace credentials. It raised the limit on a Managed Agents vault refresh token to 8192 characters. It also introduced named types for the state of organization compliance settings.